During a tidy-up of a Rust service that writes maintenance notes for elevator technicians, a reviewer flags one line in the client setup as leftover clutter. The service calls Claude Opus 4.6 on Amazon Bedrock's `bedrock-runtime` endpoint, and that line has to stay.

The line sets the API version header. The latest Anthropic SDK sends API version `2026-10-21` by default, and Claude models numbered 4.6 or lower don't support that version on Bedrock, so such requests can return a 400 error. With the Rust SDK, those models require `anthropic-version` set to `bedrock-2023-05-31` on the client builder:

```rust
let client = bedrock::ClientBuilder::from_env()
    .region("us-west-2")
    // Required for models numbered 4.6 or lower
    .default_header("anthropic-version", "bedrock-2023-05-31")
    .build()?;
```

The requirement follows the model number, so `global.anthropic.claude-opus-4-6-v1` and `us.anthropic.claude-opus-4-6-v1` both need the header.